Compliance API scopes on an Enterprise Admin API key share one precondition: they work only while the Compliance API is on. Three of them read. `read:compliance_activities` covers the Activity Feed, `read:compliance_user_data` covers user content and records, and `read:compliance_org_data` covers organization-level data such as metadata and effective settings. The fourth, `delete:compliance_user_data`, removes content such as chats, files, and projects.